**Q: When replaying a recorded demo, I assume the prompt just tells Claude to click the recorded spots in order. True?**

No. The sample `<demonstration_context>` playback prompt in Anthropic's May 13, 2026 article "Best practices for computer and browser use with Claude" has Claude work from the live page. It tells Claude to review every step and screenshot, take its own screenshot of the current state, and locate the blue-highlighted element (the recorded click marker) in that view. Claude is then to follow the same sequence while adapting to differences, using judgment to find equivalent elements if the UI changed significantly. The exact wording:

```
HOW TO USE THIS DEMONSTRATION:
1. Review all steps and screenshots to understand the complete workflow
2. Take your own screenshot to see the CURRENT page state
3. The blue highlights show which element to interact with — find it in your current view
4. Follow the same sequence of actions, adapting to any differences
5. If the UI has changed significantly, use judgment to find equivalent elements
```